**The `ant` CLI worker: tools yes, memory no**

The `ant` CLI worker, started with `ant beta:worker poll`, serves a Claude Managed Agents (beta) self-hosted environment and brings a fixed set of built-in tools. It does not mount `memory_store` resources, the memory stores attached to a session. That job belongs to `EnvironmentWorker` in the Python, TypeScript or Go SDK. The C#, Java, PHP, Ruby and Rust SDKs are no substitute, since none of them supports memory stores on self-hosted environments.